It was late on a Friday, and a site reliability engineer at a game studio wanted a quick look at the studio's Claude Tag Bundles without setting up a project or installing anything. A terminal and an API key in an environment variable were all he had.

One curl command against the Claude API's beta List Bundles endpoint does the job:

```bash
curl https://api.anthropic.com/v1/organizations/claude_tag/bundles \
    -H 'anthropic-version: 2026-10-21' \
    -H 'anthropic-beta: experimental-claude-tag-2026-10-21' \
    -H "Authorization: Bearer $ANTHROPIC_API_KEY"
```

The key goes in the `Authorization` header as a Bearer token. That header is in double quotes so that the shell substitutes `$ANTHROPIC_API_KEY`. With no query parameters, the call returns the first page of up to 20 Bundles, newest first, and it leaves out any Bundle that Claude Tag manages for itself.